**Reusing a linked workspace for EFS bucket setup**

*A platform engineer writes:* I'm reviewing a pull request for our customer bucket setup under Enterprise Frontier Safeguards (EFS). The author reuses a workspace that's already linked. My instinct was to reject it, since I believed reuse wasn't allowed. Who's right?

*Answer:* The author is on solid ground. A platform that handles customer bucket setup for EFS can reuse a linked workspace, so reuse alone isn't a reason to block the change. It is one of three tasks that belong to bucket lookup and setup for these platforms. The other two are finding buckets and reviewing the setup files. For your review, those two are useful companions: look up the bucket in question and read through the setup files before approving.